**Q: My Claude Code self-hosted runner pods on Kubernetes get restarted before they come up, and the events show liveness failures. I used the recipe's probes. What's wrong?**

The health port stays silent until the runner has registered and completed its startup checks, so a slow start can trip the probe. In the recipe, both probes hit `/healthz` on port 8080: readiness uses `initialDelaySeconds: 5` with `periodSeconds: 10`, and liveness uses `initialDelaySeconds: 30` with `periodSeconds: 30`. With those values, a runner that isn't serving within about 90 seconds is restarted. Increase the liveness probe's `initialDelaySeconds`, or add a `startupProbe`. This concerns self-hosted environments, which are in public beta on Team and Enterprise plans.